Impel's Claude-built roleplay agent cut new-product ramp time for reps from 3 to 6 months to an average of 1 month of structured roleplay and certification, according to Anthropic's case study on the automotive AI company. SVP of Operations Britt DeJohn reported up to 20% fewer escalations in the first two months of a new product or feature rollout. In the month before the case study, roughly 25% of Impel's go-to-market staff practiced voluntarily, beyond any certification requirement.